# Edit, pause, run, or delete: choosing an action for a Claude scheduled task

A scheduled task is a job that Claude repeats on a cadence you set, available on all paid Claude plans (Pro, Max, Ultra, Team, and Enterprise). When a task no longer fits your needs, the **Scheduled** page offers several actions.

| Your situation | Action |
|---|---|
| The output covers the wrong material | Open the task and edit its instructions |
| It runs too often or too rarely | Open the task and edit its cadence |
| You want to change whether Claude asks before using tools | Edit the approval mode |
| You need a break from it for a while | Pause it |
| The break is over | Resume the paused task |
| You want a result right now | Run it on demand |
| You're finished with it for good | Save your results, then delete it |

Two rows carry conditions. Editing the approval mode, such as moving a task from Auto to Manual, works on the web and in Claude Desktop, and only if your account has modes to choose from.

Deletion needs the most care. Removing a scheduled task may also remove the sessions it started, a risk that the changelog recorded on November 17. Since a task's results are reviewed in those sessions, save anything you want to keep before you delete.

Suppose you have a weekday standup summary and your team takes two weeks off. Pausing suits that case, because you can resume the same task afterward. If the team disbands instead, save the summaries worth keeping and then delete the task.